Zyte Web Data, a plugin for Claude Code that builds Scrapy spiders, offers individual stages of its workflow as standalone skills. Its marketplace listing names three:

- `/scrape-define` builds a schema.
- `/scrape-spec` explores and validates a site.
- `/scrape-codegen` generates extraction code.

These skills sit alongside `/scrape`, the command that walks a user through all five stages from defining the extraction schema to assembling the spider.